Farah and her husband have narrowed their Singapore house hunt to three places. One is an HDB flat whose asking price seems high to her. She works shifts at the airport and he teaches at a school across the island, so travel time matters as much as cost, and they want to know what is within reach of each address.

With the ANJU Singapore Property Search plugin, Claude is taught to use the tools of ANJU (anjuspace.com) for these questions. It can compare homes, which suits their shortlist. It can check HDB price history, giving Farah something to set the asking price against. It can also check what's nearby and look up commute times.

The price history named is for HDB flats specifically. Farah can ask for each check in the same conversation where they searched.